The Agent SDK monthly credit resets at the start of each billing cycle. Whatever portion goes unused does not roll over to the next cycle. This credit is the allowance for Claude Agent SDK usage that eligible Claude Pro, Max, Team, and Enterprise users can claim starting June 15, 2026, and its refresh timing follows the billing cycle of the user's plan.